# Reference card: the `user.define_outcome` event in Claude Managed Agents (TypeScript)

**Purpose.** An outcome describes a deliverable together with a rubric, the criteria by which the work is judged. The harness grades every iteration against that rubric, and the agent revises until the work passes.

**When to use it.** This event is the default kickoff for a session whose job is a single deliverable that can be checked, such as an artifact, a report or a PR. It replaces `user.message` as the kickoff. Send one of the two and never both.

**Fields.**

| Field | Meaning |
|---|---|
| `type` | `"user.define_outcome"` |
| `description` | The deliverable, stated in words |
| `rubric` | `{ type: "text", content: ... }`, with the rubric as a string in `content` |
| `max_iterations` | Optional; 3 when omitted, 20 at most |

**Call.** The event is sent with `client.beta.sessions.events.send`, in the SDK's beta namespace, to a session that already exists.

```typescript
const STARTER_RUBRIC = `# Report rubric - starter, tune the criteria
- Output is a single \`report.md\` in /mnt/session/outputs/
- Every claim cites a source URL
- Includes a summary table with one row per competitor
- Prices are current as of the run date and each row says where it was read from
- No placeholder text, TODOs, or empty sections remain
`;

await client.beta.sessions.events.send(session.id, {
  events: [
    {
      type: "user.define_outcome",
      description: "Write a competitor-pricing report as report.md",
      rubric: { type: "text", content: STARTER_RUBRIC },
      max_iterations: 5,
    },
  ],
});
```

**Rubric format.** A text rubric can be an ordinary Markdown list in which each line is something that can be checked. The five lines above cover the file and its location, citations, the table, the freshness and origin of prices, and completeness. Treat them as a starting point and tune the criteria to the job.